**Q: New to running Claude Enterprise, and finance keeps asking where the money goes. What do I have available for seeing and reporting spend?**

Anthropic's webinar "Controlling Cost and Maximizing Value: Guidance for Enterprise Admins" lists six Claude Enterprise tools under tracking and reporting:

1. The analytics dashboard.
2. Analytics Chat, which answers cost questions in natural language.
3. Letting members see their own spend.
4. The spend report CSV export.
5. The Analytics API, for usage and cost data.
6. The Compliance API, for audit logs.

The two APIs serve different purposes. Usage and cost figures come from the Analytics API, while audit logs come from the Compliance API. For a file to hand to finance, the spend report CSV export is the item on the list that fits.